**How would I know if my civil chart used a state-specific element list instead of the baseline?**

The chart says so at the top. Under the claim-chart skill in Anthropic's claude-for-legal repository, when a Delaware, New York or California formulation differs materially from the baseline elements, the civil element chart opens with a one-line callout. Its template reads:

> **Jurisdiction note:** You told me this is a [DE/NY/CA] matter. Here's how [jurisdiction]'s formulation differs from the baseline: [divergence]. The chart below uses the [jurisdiction] formulation. If that's wrong, say so and I'll reload.

The note does three things: it states the divergence, identifies which formulation the chart uses, and offers to reload the elements if the choice is wrong.